# Troubleshooting: Claude Opus 5.5 got faster but misses more after a switch to `low` effort

**Symptom.** An agent on Claude Opus 5.5 was moved from `medium`, its default effort, to `low`. Tasks finish sooner and cost less, but wrong answers or missed defects have increased.

**Cause.** The effort parameter on the Claude Messages API sets how much the model thinks, calls tools, and verifies its own work. Reducing it usually lowers cost per task and often time, and the accuracy lost depends on the task and the model.

**How large a loss is plausible?** Anthropic measured Opus 5.5 at `low` against `medium`:

| Benchmark | Score change | Saving |
| --- | --- | --- |
| HLE | 3.4 points lower | 30% less time |
| DRACO | 13.3 points lower | 84% less time |
| Internal physics problems | 14.0 points lower | 47% less time |
| Internal defect search | 34 points lower | About a fifth of the cost |

Times are for the typical task. On the SWE-bench Pro subset, `low` solved 87.4% at $0.11 USD per task against 92.8% at $0.21 USD for `medium`.

**A common source of the mistake.** Results from another model may have justified the change. Claude Fable 5.2, going from `high` to `low`, lost only 4.3 points on the same defect-search benchmark for 37% less, and 3.3 points on DeepResearch Bench II, where `high` cost 3.2 times as much. Those figures do not carry over to Opus 5.5.

**Fix.** Restore `medium` and measure the model you ship on your own tasks. If more accuracy is needed, `high` reached 95.3% at $0.29 USD per task on the SWE-bench Pro subset, while `xhigh` reached 96.7% at $0.74 USD in a single run. These costs are per task, not per solved task.